An Owner who wants to see, across the whole organization, what Claude Tag has scheduled in Slack, which memory files it keeps, and what network calls it made through Agent Proxy (exported hourly) finds all three in one place. That place is the Activity page, reached from Organization settings under Claude Tag. If someone with the built-in Admin role finds the page closed to them, that is expected, because only Owners can open it.